**Here-strings for generated `ant` bodies**

A here-string, `<<<"$body"` in bash and zsh, hands a variable's contents to a command on stdin. With Anthropic's `ant` CLI for the Claude API, it is how a program's output becomes a request body: capture first, then send.

```sh
body=$(python3 gen.py) && ant ... <<<"$body"
```

The `&&` stops `ant` from running when `gen.py` fails. One exception applies. A here-string can put the body in a temp file, so when a required field holds a secret, pipe from `printf`:

```sh
printf '%s' "$body" | ant ...
```